**Every isolated session fills the disk**

Kwame develops game tools in a huge repository full of packages he never touches. Each time he starts Claude Code with `--worktree`, which runs the session in a new git worktree apart from his main checkout, he waits for the full tree to be written and watches his free space shrink.

The `worktree.sparsePaths` setting fixes both symptoms. It relies on git sparse-checkout, so only the directories he lists, together with root-level files, are written to disk. Worktrees in a large repository then start faster and use less space.

```json .claude/settings.json
{
  "worktree": {
    "sparsePaths": [".claude", "tools/editor"]
  }
}
```

Each entry is a directory, and paths are relative to the repository root. Kwame writes `tools/editor` in full even when he launches Claude Code from somewhere inside `tools/`.